A journal club organizer keeps hearing the same complaint from lab members: the reviewers judged their papers on something the work never set out to do. She wants a short list of how this tends to go wrong.

Phase 6, Avoiding Metric Mismatch, in the Optimization Function Selection reference of the scientific-problem-selection skill (part of Anthropic's bio-research plugin) names four common mismatches between a project and its reviewers:

1. Basic science judged by technology metrics.
2. Technology judged by basic science metrics.
3. Within-category confusion, where reviewers think both axes of a framework are required when either one will do.
4. Time horizon mismatch, where long-term fundamental research meets a demand for immediate impact.

The skill treats different project types as deserving different metrics and traces much conflict between authors and referees to confusion over which category a project falls under. Each mismatch comes with a remedy based on explicit framing.